In the UK, privilege for in-house counsel is generally recognized, subject to the "dominant purpose" test and to scrutiny of whether advice was legal or commercial. In the US, such communications are generally protected if their purpose was obtaining or providing legal advice and the lawyer acted in a legal rather than business capacity, a question that depends on the facts and is disputed. These summaries support the position that in-house privilege varies by jurisdiction and is contested, as stated in the privilege-log-review skill of Anthropic's litigation-legal plugin in the claude-for-legal repository.